"The path to an AI-native SDLC", an Anthropic article from December 17, 2026, argues that speeding up one stage of the software development lifecycle (SDLC) isn't enough. AI-assisted coding gets more work moving, the authors say, but that work backs up at code review and release evidence. Their advice is that an organization doesn't have to change everything at once. It should find the stage where work waits the longest, fix that stage with one team, and then move to the next one.